# How managed settings control Claude Code's OpenTelemetry destination

Claude Code can export usage telemetry over OTLP, the OpenTelemetry protocol, to a collector. Each kind of data (metrics, logs, traces) is called a signal. A generic variable such as `OTEL_EXPORTER_OTLP_ENDPOINT` covers all signals, while a per-signal variable such as `OTEL_EXPORTER_OTLP_LOGS_ENDPOINT` covers one.

Administrators configure telemetry for all users through managed settings, but developers can set the same variables themselves. From v2.1.217 onward, Claude Code resolves such conflicts at startup. When managed settings contain an `OTEL_EXPORTER_OTLP_*` variable, the developer-set variables that conflict with it are removed, and a warning goes to the debug log. Sessions that export to the Enterprise Admin Console's collector are a separate case, and the rules below are not the ones to follow for them.

What gets removed depends on the managed variable:

- **`OTEL_EXPORTER_OTLP_ENDPOINT`** removes every per-signal endpoint a developer set. No developer can send one signal to another collector, so the administrator has no need to repeat the per-signal endpoints in managed settings.
- **`OTEL_EXPORTER_OTLP_PROTOCOL`** removes every per-signal protocol a developer set.
- **`OTEL_EXPORTER_OTLP_HEADERS`, `OTEL_EXPORTER_OTLP_CLIENT_KEY`, or `OTEL_EXPORTER_OTLP_CLIENT_CERTIFICATE`** removes the developer's per-signal versions of that same variable, along with all developer-set endpoint variables, generic and per-signal alike.

The credential rule reaches furthest for a reason. If a developer's endpoint survived, the organization's credentials would be sent to a collector that managed settings never selected.

All of these removals affect delivery only. They decide where telemetry goes and leave unchanged what Claude Code collects.